**Q: Haiku 4.5 subagent, Claude Code on Bedrock, auto mode. Any version requirement for the action checks?**

Yes: Claude Code v2.1.341 or later. Auto mode checks are the reviews that Claude Code asks Amazon Bedrock to perform on Claude's actions before those actions run. For subagents on Haiku 4.5, and equally for subagents on Opus 4.5, these checks need at least v2.1.341, so update if your installation is older.

Don't expect the same update to cover every model. Claude Code doesn't request Bedrock checks for subagents on Sonnet 4.5, Opus 4.1, or older models. Those subagents need their `model` field changed to the full ID of a newer model, such as Sonnet 5.